RAG for projects does not lower the quality of Claude's responses. With retrieval augmented generation (RAG) enabled, accuracy remains consistent with in-context processing, while the project gains a larger capacity. Retrieval is also optimized so that response times stay quick as more files and information are added. These properties apply on the plans that offer the feature: Pro, Max, Ultra, Team, and Enterprise.